Creating Zoom meetings and understanding what the `join_url` meeting link is comes first, and embedding meetings correctly comes second. That is the order set by the Zoom plugin for Claude, a partner-built plugin in Anthropic's knowledge-work-plugins repository, for the use case of choosing between meeting links and embedding. Each step has one skill attached: step 1 uses `zoom-rest-api`, and step 2 uses `zoom-meeting-sdk`.